**Q: We plan to write a separate statistical analysis plan. I take it we can keep the protocol's own statistics sections brief?**

You can. The NIH/FDA protocol template in Anthropic's clinical-trial-protocol skill says that if a separate Statistical Analysis Plan (SAP) will be developed, the statistical subsections of the protocol can be summarized. The protocol should state whether there will be a formal SAP. Timing matters: a formal SAP should be completed prior to database lock and unblinding of the study data. The template describes the SAP as generally including additional statistical analysis detail, for example more detail on analysis populations and a summary of statistical strategies.